Some credentials on Claude Platform act as a non-human identity instead of as a person. Workload Identity Federation (WIF) tokens work this way, and so do service account keys. The identity behind them carries an ID beginning with `svac_` and is called a service account. An administrator of a Claude Console organization can create and manage these accounts through the Admin API, but only by sending an `org:admin` access token in the `authorization: Bearer` header. That token is equally mandatory for the endpoints that handle federation issuers and federation rules.